**Deciding whether Rogo covers a finance team's work**

Rogo is a finance research platform powered by Claude. A team weighing it can check its own recurring tasks against what Rogo's Claude Marketplace listing says the product does, which in summary is generating institutional-grade decks and financial models and conducting company and market research.

*Does the team spend time on client-facing documents?* Rogo builds presentations. Named examples include pitch books, memos for investment committees, CIMs (confidential information memorandums), valuation packs and overviews of an industry, plus other client-ready materials.

*Does the team build valuation or transaction models?* The model types Rogo generates are DCFs (discounted cash flow), LBOs (leveraged buyout), merger models, operating models, trading comps, transaction comps and forecasts. "Comps" here means comparables analysis, whether of traded companies or of past transactions.

*Does the team need help preparing for important calls?* The listing claims Rogo assists with preparation for critical decisions. It names streamlining deal work, diligencing opportunities, answering investment questions and getting up to speed ahead of meetings.

*How would the organization pay?* Rogo is sold through the Claude Marketplace. If the organization has an existing Anthropic commitment, it can apply that commitment to buying Rogo. The listing invites organizations to contact the team to work out the right path for them.